In a Claude API conversation with thinking and tools, a fresh thinking block appears once the tool exchange is over and the person sends another message. For example, turn 1 requests a tool, turn 2 returns the result and gets a reply, and turn 3 opens with new thinking. The trigger in turn 3 is the new `user` turn, which sits outside the tool use cycle.